A `SplitScore` carries one number and optional statistical context in the hillclimb state schema (v2) for eval reports.

```ts
{
  score:  number,
  ci_lo?: number,
  ci_hi?: number,
  n?:     number,
  significant?: boolean,
}
```

`score` is the value itself, `ci_lo` and `ci_hi` bound its confidence interval, and `n` is a count. The boolean `significant` is judged against the baseline variant. Setting it to `false` makes the report grey out the score and attach a "within noise" badge.